Could a contractor get around a lockdown by giving his own Claude Code add-on the same name as the company's approved one? A bank's security reviewer asks this before signing off.

Under `allowManagedModsOnly`, an option of the built-in `sec-default` plugin that limits mods to the organization's and the built-in ones, renaming does not help. A mod is a plugin whose behaviour lives in a hooks module, and plugins sit in tiers; those a person installs sit in the `user` tier. `sec-default` decides by the tier the Claude Code CLI pins on the module and reads nothing the module says of itself. The contractor's copy is still in the `user` tier and stays out.

The same rule can catch the bank's own plugins. An organization's plugin that no list seats is also in the `user` tier, so it loses its module and keeps its command hooks.